**I'm a new org owner in Claude for Government. I've been clicking all over the Seats page trying to move someone to another tier, and nothing is editable. Am I missing a permission?**

You aren't missing a permission for that page. The **Seats** page in Claude for Government is read-only: it reports how many seats each seat tier has and how many are assigned, and that is all it does. To move a user onto a different tier, go to the **Users** page. To create a self-managed tier or edit one, go to the **Tiers** page. Changing the number of seats the organization holds is a separate task as well. It goes through a tenant administrator, unless your organization manages its own billing account, in which case a Primary Owner uses Seats on the Billing page.